**I've got twenty captured conversations ready. What comes before replaying them to count thinking-block breaks?**

Prove that a break would be reported at all. On preserved-thinking models such as Claude Haiku 5.5, an edit to an earlier turn invalidates the thinking blocks after it, but your counts deserve trust only once the API has flagged a conversation that you broke deliberately. The `--self-test` flag does this:

```text
python3 shared/preserved-thinking-migration/drop_block_probe.py --self-test --model <the target model id> --yes
```

It mints a thinking block, replays it unchanged, then replays it with the first user message edited and expects a `thinking_dropped` entry. Should it print `NOT WIRED`, the check isn't running and numbers from your twenty captures would mean nothing. The three requests are billed, so get approval first.